**The gateway won't start and the error names a header**

A Claude apps gateway that fails at boot with an error naming a header may have a reserved name among an upstream's fixed headers. Look in `gateway.yaml` for `user-agent`, `content-type`, `host`, `x-api-key`, or `authorization`, and for names prefixed `x-amzn-`, `x-amz-`, `x-goog-`, or `anthropic-`. All of these are among the reserved names. Rename or remove the entry in the upstream's `headers:` map, the option that adds static headers and needs Claude Code v2.1.277 or later on each replica.